**Finding a guided start with Cowork**

A bookkeeper at a small landscaping firm has heard colleagues talk about handing routine work to Claude, but she has never set anything up herself and wants someone to show her the steps in order. Her month-end schedule also makes any single fixed date hard to commit to.

Anthropic's Customer Success Team runs a recurring webinar that suits her, called "Building your first workflow with Cowork." It is a step-by-step guide to launching a first workflow with Cowork, which Anthropic describes as an agentic partner. Because the webinar is offered on multiple dates, she can pick a session that falls outside her closing week. The featured speakers are Amelia Pedone and Shannon McNeil, both in Customer Success at Anthropic. The webinar's page is at https://claude.com/resources/webinars/recurring-building-your-first-workflow-with-cowork.